The Sent plugin, a messaging plugin in the Claude marketplace, covers several channel-specific tasks according to its listing. It can be used to register US A2P 10DLC brands and campaigns, to author WhatsApp templates, and to launch RCS agents. The listing limits the A2P 10DLC registration to the US and names both brands and campaigns as things that can be registered. These tasks sit alongside the plugin's general role of sending and managing SMS, WhatsApp, and RCS messages.